**`checkout_handoff`**

`checkout_handoff` is a method of `StorefrontBackend`, the abstract class that a shopping agent deployment implements in anthropics/commerce-agents (`shopping_agent/backend.py`). It names where payment happens, either a hosted checkout URL or one such URL per seller, and the host renders what it names. The method has a default implementation. Neither `checkout_handoff` nor any other `StorefrontBackend` method places an order or moves money.